"How to get to production faster with Claude Managed Agents" was a session at Code w/ Claude 2026. It covered how to build a production-grade agent and deploy it at scale using Managed Agents, the Claude Platform offering that, by Anthropic's account, handles secure infrastructure, state management, permissioning and the reworking of agent loops for each model upgrade. The session's page on claude.com offers a recording to watch.